`output_config.effort 'xhigh' is not supported when thinking is disabled on this model. Use effort 'high' or below, or enable thinking.` Claude Sonnet 5.5 returns this 400 when thinking is off at `xhigh`, and `max` is refused too. Changing effort on a single message also fails, as does adding `display`, `budget_tokens` or `block_binding` to the thinking object. All of these limits belong to `between_tools`, a type that every other model rejects. A valid combination for Claude Sonnet 5.5 on the Claude API:

```json
{
  "thinking": {"type": "between_tools"},
  "output_config": {"effort": "high"}
}
```